`hoursBack` sets the lookback window of the urgent-support action (`label_urgent_customer_support`), a one-click chat operation in the email-agent demo of `anthropics/claude-agent-sdk-demos`. The TypeScript handler does not search by the hour. It divides the value by 24 and rounds up to whole days, so any value below 24 still searches a full day of email sent to `support@company.com`.

```typescript
const query = `to:support@company.com newer_than:${Math.ceil(hoursBack / 24)}d`;
const emails = await context.emailAPI.searchWithGmailQuery(query);
```